On Amazon Bedrock's `bedrock-runtime` endpoint, mid-conversation system messages let a request give Claude system instructions partway through a conversation. They are offered through the InvokeModel API, and only on select models. Claude Sonnet 5 is not among the models that have the feature. When the chosen model lacks support, two alternatives remain: migrate to a model that supports mid-conversation system messages, or place the instructions in the top-level `system` field.